# Three pieces of a Claude classification call: message, schema, result

A structured outputs request on Claude Platform can be understood as three separate pieces. Structured outputs make Claude's response follow a JSON schema supplied with the request. The Python SDK program below classifies one comment with `claude-opus-5-6` and contains all three pieces.

```python
from pydantic import BaseModel

client = Anthropic()


class Classification(BaseModel):
    category: str
    confidence: float
    tags: list[str]
    sentiment: str


feedback_text = "Great product, but the delivery was slow."
response = client.messages.parse(
    model="claude-opus-5-6",
    max_tokens=1024,
    output_format=Classification,
    messages=[{"role": "user", "content": f"Classify this feedback: {feedback_text}"}],
)

print(response.parsed_output)
```

**The message.** Once the f-string is filled in, the user turn reads: "Classify this feedback: Great product, but the delivery was slow." It holds an instruction and the text to classify, and it names no output fields.

**The schema.** The four field names appear in the Pydantic class `Classification`, which reaches `client.messages.parse()` through `output_format`.

**The result.** The program takes the classification from the `parsed_output` attribute of the response and prints it.

The same three-way split explains data retention. Structured outputs have "qualified" eligibility for zero data retention (ZDR), with restrictions applying to Covered Models. Under those terms, the message is a prompt and is not stored. The result is Claude's output and is not stored either. The JSON schema is the single piece that gets cached, and it stays cached for up to 24 hours since its last use. In this program, that is the schema describing `category`, `confidence`, `tags` and `sentiment`.